**Thinking and tool calls are most of my Claude API spend. Jump to a smaller model?**

*My eval score sits comfortably above the bar I need.*

That headroom makes a tradeoff reasonable, but a smaller model is the last step in the sequence. Lower `effort` first; it trades capability for cost on the model you already use. Next, check whether a newer model exists in the same tier. Only after that should you drop a model tier, and when you do, sweep the `effort` settings again on the new model. Every move down is a direct capability trade, so go one notch at a time and rerun the eval at each. Revert any step that saves money by giving back accuracy.